**Type hints and @mcp.tool: validation and registration**

Type hints and the `@mcp.tool` decorator each do an automatic job in the MCP Python SDK. A type hint on a tool function's parameter, such as `str`, provides automatic validation. The decorator registers the function as a tool on the Model Context Protocol (MCP) server. This version 1 example shows both, with `mcp` as a `FastMCP` server, `Field` from Pydantic and `docs` as a dictionary:

```python
@mcp.tool(
    name="read_doc_contents",
    description="Read the contents of a document and return it as a string."
)
def read_document(
    doc_id: str = Field(description="Id of the document to read")
):
    return docs[doc_id]
```